Total prompt size for a Claude API request that uses prompt caching equals `input_tokens + cache_creation_input_tokens + cache_read_input_tokens`. The three terms come from the response's `usage` object and cover uncached tokens, tokens written to the cache and tokens read from the cache. No single one of them is the total. In Python:

```python
total = (response.usage.input_tokens
         + response.usage.cache_creation_input_tokens
         + response.usage.cache_read_input_tokens)
```